**One of our roles needs 26 Agent Skills. Can a single Claude API request carry them all?**

No. A Claude API request supports at most 20 Agent Skills, so 26 won't fit. You have two options to consider:

1. **Consolidate.** Merge narrow Skills into broader ones, provided the merged Skill's evaluations show performance equivalent to the Skills it replaces.
2. **Route.** Send requests to different Skill sets according to task type, so that each request includes 20 or fewer.

Staying under 20 doesn't guarantee good selection. Skill names and descriptions compete for attention in the system prompt, so measure recall accuracy with your evaluation suite as well.